A comic-book subscription service wants an agent to assemble a new-release roundup every Tuesday without a home-grown cron server. Its developer builds raw HTTP requests and needs to know what to send, and whether picking another model or platform avoids beta status.

Scheduled deployments in Claude Managed Agents fit the goal: they let an agent start sessions on a recurring cron schedule. The required beta header is `managed-agents-2026-04-01`. Beta headers give access to experimental features before those become part of the standard API.

Switching models changes nothing here, since scheduled deployments are in beta on every model. The same holds for platforms. The Managed Agents API has beta status on the Claude API, on Claude Platform on AWS, and on Claude Models on Google Cloud (Anthropic managed). The roundup job carries that header value whichever of the three the service uses.